**Claude has no connection for the team's tracker**

Ravi, a QA tester, asks Claude in his team's Slack channel to look up open bugs in their issue tracker. Claude says it has no connection for that service, so Ravi starts copying tickets into the thread one at a time.

In Claude Tag (Claude in Slack), a channel reaches a tool or service through a connection attached to it. This reply means the channel likely hasn't been given one for the tracker. Ravi should ask his admin to add a connection for this channel. The admin is whoever manages the organization's Claude account at claude.ai, often a different person from the Slack administrator.

Once it's added, Ravi asks Claude to use the tracker by name, or starts a new thread, which picks up the connection on its own. Asking `@Claude what can you access from this channel?` in a new thread should then list the service.